**`sensitivityLabels`**

`sensitivityLabels` is an array of objects on the `microsoft365` entry of `managedMcpServers` in Claude Desktop on 3P (third-party). It lists Purview labels, and the Microsoft 365 connector blocks content that carries them: Outlook email, plus Word, Excel, PowerPoint, PDF and MP4 files in OneDrive and SharePoint. All devices should be updated before it is set, because an older version blocks only files, or nothing.